**I'm new to workload identity federation with the Claude API. What do I put in `issuer_url`? Is something close to my provider's address good enough?**

Close is not enough. A federation issuer is the record of an external OIDC identity provider that your organization trusts, and its `issuer_url` is the value that Anthropic compares with the `iss` claim of incoming JWTs. The two must match exactly. A practical way to get it right is to decode a token from your provider and copy its `iss` claim character for character into the body of `POST /v1/organizations/federation_issuers`. For example, if tokens carry `"iss": "https://token.actions.githubusercontent.com"`, register this:

```json
{
  "issuer_url": "https://token.actions.githubusercontent.com",
  "name": "github-actions"
}
```